Operational data and context that a person keeps in Airtable can be brought into the flow of a Claude conversation, so that the chat draws on those records. The marketplace entry on claude.com that offers this is the Airtable connector for Claude. "Bring your structured data to Claude" is the tagline shown beneath its name in the Claude marketplace.